**Recipe: a Messages call with a conversation ID inside your own span (Anthropic PHP SDK)**

*You need:* an `Anthropic\Client` in `$client`, and an OpenTelemetry tracer provider that was registered globally before the call runs.

*You get:* a Claude request that runs within an application span named `summarize_issues` and carries the conversation ID `conv_42`.

```php
use OpenTelemetry\API\Globals;

$span = Globals::tracerProvider()
    ->getTracer('my-service')
    ->spanBuilder('summarize_issues')
    ->startSpan();
$scope = $span->activate();

try {
    $message = $client->messages->create(
        maxTokens: 1024,
        messages: [['role' => 'user', 'content' => 'Summarize the open issues']],
        model: 'claude-opus-5-6',
        requestOptions: ['openTelemetry' => ['conversationId' => 'conv_42']],
    );
} finally {
    $scope->detach();
    $span->end();
}
```

*Steps:*

1. Ask `Globals` for the tracer provider, request a tracer by name, then build and start the span.
2. Activate the span and hold on to the returned scope.
3. Call `messages->create()` within the `try` block, with `maxTokens`, `messages` and `model` as usual.
4. Add `requestOptions`, nesting `conversationId` under its `openTelemetry` key.
5. Detach the scope and end the span in `finally`, so both steps still run if the call throws.

*Where settings live:* the PHP SDK accepts OpenTelemetry configuration at two levels. Anything passed as the `openTelemetry` named argument of `new Client(...)` configures that client. Anything placed under `openTelemetry` in `requestOptions` is for the single call that carries it. This recipe uses the second level for the ID, so the next request on the same `$client` can pass a different value without a new client being constructed.